**The `offline_access` scope**

`offline_access` is the scope that a Linked billing OAuth app (Claude Platform, beta) requests to get refresh tokens, which obtain new access tokens without asking the customer again. You can ask for it after turning on **Offline access** on the app's **Permissions** tab in the Claude Console. When you send each customer to approve, ask for both scopes together:

```
billing:attribution offline_access
```